**Q: New to this. What do I need installed for the Chat SDK × Claude Managed Agents quickstart, and is there a guided way to set it up?**

Two prerequisites: Node 22.9 or later, and Anthropic auth. For auth you can use an API key or run `ant auth login` once. The guided route is to let Claude do the setup from inside the quickstart's folder in the anthropics/claude-quickstarts repository:

```bash
cd managed-agents/chat-sdk
claude "walk me through setting up the Chat SDK and Claude Managed Agents"
```

Claude then reads the quickstart's `skill.md`, the file that contains the setup walkthrough, gotchas and debugging notes, and drives the whole setup.